**Can I have Claude Code check my project for vulnerabilities before I commit, without opening a pull request first?**

Yes. The `/security-review` command in Claude Code is made for that: it runs an ad-hoc security analysis from your terminal before you commit code.

```
/security-review
```

When you run it, Claude searches your codebase for potential vulnerabilities and provides detailed explanations of any issues it finds. Anthropic introduced the command on August 6, 2025, alongside a separate GitHub action that handles the pull request stage.